**A one-line acknowledgment is enough for most browser actions**

`Clicked element ref_2.` is a complete, valid reply to a click that Claude requested in a browser your application runs. Actions such as clicking, hovering, or typing are answered with a `text` block, and so are members that produce output, where the text is that output. Six members are different: four tab-management members (`new_tab`, `list_tabs`, `switch_tab`, and `close_tab`) reply with one `browser_state` block, and two must reply with an `image` block. Those two, in Claude's browser use tool (`browser_toolset_20260801`), are `screenshot` and `zoom`.